**Q: Every single prompt fails with the same "JSON schema is invalid" 400. I haven't updated Claude Code in a while. Related?**

It can be. The error `tools.N.custom.input_schema: JSON schema is invalid` means a tool in the request declared an input schema that fails the Claude API's validation, so the API refused the whole request. Before v2.1.300, Claude Code didn't retry the request without the rejected tool's parameters. The error therefore repeated on every request that included that tool, which matches what you describe. The same applies to the variant about property keys not matching a pattern.

If your Claude Code version is earlier than v2.1.300, update it from your shell:

```bash
claude update
```